**Q: How do you decide between a plain tool definition and a strict one on the Claude API? Looking for rules of thumb.**

Reach for strict tool use, which means `strict: true` on the tool definition, in four situations:

- The tool is complex, with nested properties in its schema.
- Your function calls must be type-safe.
- You need the tool's parameters validated.
- You are building an agentic workflow.

The last case matters because reliable agentic systems require guaranteed schema conformance. A non-strict tool might receive `"2"` in place of `2`, or a call with a required field missing, and that causes a runtime error. With strict mode, the `input` follows your `input_schema` whenever the stop reason is `tool_use`. Strict schemas are limited to a supported subset of JSON Schema.